A founder is planning an AI agent that must work alone for long stretches, and she wants a published account of a startup that has already shipped one. Anthropic published such an account on July 22, 2026: "How Outtake built a cyber investigator on Claude," written by Michael Segner. It belongs to the series "How startups build with Claude," which highlights how startups are transforming their industries with AI.

The article describes the Recon Agent, a long-running autonomous cyber investigator that the AI cybersecurity company Outtake built on Claude. It names the two tools the team used, Claude Code and the Claude Agent SDK. The founder's concern is close to the article's stated theme, which is how Outtake keeps multi-hour agent sessions on track while they uncover attack network operations.